`This turn stopped because 5 model responses` is the opening text that identifies one of the two causes of `tool_use_limit_reached_error` in self-hosted Claude Managed Agents. A message that starts this way means that replies ran out of room during a tool call. The remedy is to break up the request and ask the agent for the work in smaller pieces.